A reviewer looking at a pull request or commit that shows the Claude GitHub App, with a link back to a Slack thread, can follow that link to the conversation where Claude Tag took on the task. In Slack itself, the same work appears as messages from the Claude app. Someone hunting for a sharing option on an artifact Claude Tag published will not find one: access to the channel it came from decides who can open it.